**Exact copy or edited copy of a message thread?**

Ask one question before spinning a new thread off an existing one in the Claude SDK: does the history need to change? With message threads (beta, header `message-threads-2026-08-12`), an unchanged history, including its fields and request options, comes from `thread.fork()`. Two cases call for an edited history. One is discarding the most recent turns. The other is a new `system` or `tools` value on a model with preserved thinking, where the thinking blocks have to be left out. For either, read `thread.params`, adjust it, and pass the result to the method that creates a helper.